**Rounding of `starting_at` and `ending_at`**

`starting_at` and `ending_at` are both rounded down by Claude Platform's beta Usage and Cost Analytics API. The target is a UTC bucket boundary when `time_bucket_width` (the size of each time bucket) is set, and the hour otherwise. With `time_bucket_width=1h`, a start of `2026-09-01T10:43:00Z` becomes `2026-09-01T10:00:00Z` and an end of `2026-09-01T15:43:00Z` becomes `2026-09-01T15:00:00Z`. The response spans 10:00 to 15:00 UTC.